A client that reads a tool's arguments from the first event of a streamed tool call ends up with nothing, because the Claude Messages API sends `{}` there. What that event does provide is the call's identity. For a `claude-opus-5` weather request, it gave the tool name `get_weather` and the call ID `toolu_01T1x1fJ34qAmk2tNTrN7Up6`. The handler can record those two values from `content_block_start`, then build the arguments by accumulating the partial JSON strings delivered in the following `input_json_delta` events.